**Q: I've trained a resolVI model on my Visium slide. How do I get clusters out of it and see where they fall on the tissue?**

Pull the model's latent representation and cluster on that. The spatial transcriptomics reference in the scvi-tools skill of the Bio-Research plugin (anthropics/knowledge-work-plugins) stores the representation from resolVI, the spatial gene expression model in `scvi.external`, in `adata.obsm["X_resolVI"]`. It builds a scanpy (`sc`) neighbor graph on that embedding, computes a UMAP, runs Leiden clustering at resolution 0.5, and draws the clusters spatially with squidpy (`sq`):

```python
adata.obsm["X_resolVI"] = model.get_latent_representation(adata)

sc.pp.neighbors(adata, use_rep="X_resolVI")
sc.tl.umap(adata)
sc.tl.leiden(adata, resolution=0.5)

sq.pl.spatial_scatter(adata, color="leiden")
```

Here `model` is the trained `scvi.external.RESOLVI` object and `adata` is the spatial AnnData it was trained on.